**Finance asked why our pair-programming feature uses more tokens than the fire-and-forget one. Both run Claude Opus 4.8. What do I tell them?**

Point to the user turns. Claude Opus 4.8 tends to use more tokens in interactive settings, primarily because it reasons more after user turns. Your pair-programming feature is an interactive, synchronous agent with multiple user turns. The fire-and-forget feature is an autonomous, asynchronous agent with a single user turn. Token usage and behavior can differ between those two kinds of coding agent on the same model, so the gap matches a known tendency of Claude Opus 4.8. That extra reasoning can also improve coding results in long interactive sessions.